An agent that operates a desktop audio editor for a podcast team crashes now and then with a Python `KeyError` on `"coordinate"`. The developer's click handler reads `tool_input["coordinate"]`, assuming that every click comes with a position.

That assumption is wrong for the Claude API's computer use tool (`computer_toolset_20260801`). The `coordinate` input of the `left_click` member is optional. When Claude leaves it out, the click belongs at the current cursor position. The handler should read the field with `.get` and treat `None` as "click where the cursor already is":

```python
def click(coordinate=None):
    if coordinate is None:
        return "clicked at current cursor"
    x, y = coordinate
    return f"clicked at ({x}, {y})"

result = click(tool_input.get("coordinate"))
```

In this sketch, `tool_input` is the `input` of Claude's `tool_use` block, and the function returns only placeholder text. The team's real version performs the mouse click in both branches before returning its message.